Editors at a cookbook publisher tidy up by removing old sessions of their recipe-formatting agent, and the disks those sessions used have become an informal archive of drafts. The cluster runs release 0.16.0, and an upgrade is scheduled.

That archive may not survive. Upgrading self-hosted Claude Managed Agents on Kubernetes from 0.16.0 or earlier can permanently delete the `/workspace` volumes of sessions that were deleted or lost in a restore. Rescue has to happen before the upgrade, while the old release is still running. First, find the affected sessions in the log of the dispatcher, the component that manages an environment's sandboxes; check each environment, looking for lines that contain both `could not check the claim's session` and `403 Forbidden`. Second, copy the wanted files out of those sessions' volumes using the team's own Kubernetes tools.